Late at night, Diego stepped his Claude Code conversation back past a failed database experiment and quit straight away. The next morning he opens the session and finds the discarded messages there again.

In Claude Code, rewound messages can return if you exit before sending your next prompt. To remove them, Diego follows these steps:

1. Run `/rewind` in the session to open the rewind menu.
2. Select the prompt he rewound to the night before.
3. Select the **Restore conversation** option.
4. Send Claude a prompt before exiting.

The last step matters, since exiting without a new prompt is the condition under which the messages came back. His files need no repair. Any files he restored stay as the rewind left them.